**Same family, so a server-side fallback from Claude Sonnet 5.5 to Claude Sonnet 5 should be seamless for thinking, yeah?**

The request goes through, but the reasoning does not carry over. Claude Sonnet 5 does not read thinking blocks produced by Claude Sonnet 5.5, which makes this fallback a downgrade for preserved thinking. The Claude API leaves those blocks out of the call with the reason `model_binding_mismatch`.

No error will warn you. The response is a 200 whether `prefix_mismatch_behavior` is `"error"` or `"drop_block"`, because that setting concerns edited histories, and the check on which model can read a block has no error setting. Turn on the preserved-thinking beta header to have the dropped blocks reported. Going the other way, from Claude Sonnet 5 to Claude Sonnet 5.5, keeps the reasoning.